Whether a duplicated Claude Code session changes files directly or in a separate worktree depends on the setup. Normally it is told to make its own worktree before touching code, unless it is a copy that edits in place. In a folder that isn't a git repository, that instruction reaches only a copy moved out of a worktree created by a hook; lacking a `WorktreeCreate` hook, edits happen in place. These rules govern copies made with `/fork` and listed in agent view (research preview).